An IT administrator at a chain of climbing gyms has clicked through every settings screen in claude.ai. He is hunting for a switch that lets staff reach the in-house class-scheduling server, and he can't find one.

The feature he wants is MCP tunnels, which add a private Model Context Protocol (MCP) server as a custom connector. No member of an organization can switch them on in claude.ai. Three conditions apply:

- The organization is on the Claude Enterprise plan, the only claude.ai plan that offers tunnels.
- Its compliance configuration allows them. Some configurations don't, and the HIPAA configuration is one example.
- Anthropic has granted the organization access.

To request access, he asks the company's Anthropic account team and includes the organization ID from **Organization settings > Organization and access**. Once access is granted, members with the Owner or Primary Owner role see **Tunnels** in **Organization settings**.